Under `drop_block`, the preserved-thinking behavior in which the Claude API drops a replayed thinking block that no longer matches its conversation, one edit is reported many times. Take a ten-turn conversation on a model with preserved thinking, such as Claude Fable 5.2, whose history is edited once, at turn 3. Eight of its responses carry `input_transformations` entries, the records of dropped blocks. The conversation still has just one break, since the stale reasoning is resent and fails again each time.